**Annotated listing: a `ConversationManager` class for the Anthropic Python SDK**

One small class can hold everything a multi-turn chat with Claude needs. It exists because the Claude Messages API is stateless: nothing from one call survives to the next, so each request must include the whole conversation so far, unless the application uses a message thread.

```python
import anthropic

class ConversationManager:
    def __init__(self, client: anthropic.Anthropic, model: str, system: str = None):
        self.client = client
        self.model = model
        self.system = system
        self.messages = []                                               # (1)

    def send(self, user_message: str, max_tokens: int = 16000) -> str:
        self.messages.append({"role": "user", "content": user_message})  # (2)
        response = self.client.messages.create(                          # (3)
            model=self.model,
            max_tokens=max_tokens,
            system=self.system,
            messages=self.messages,
        )
        assistant_message = next(                                        # (4)
            (b.text for b in response.content if b.type == "text"), ""
        )
        self.messages.append({"role": "assistant", "content": assistant_message})  # (5)
        return assistant_message
```

1. The constructor requires a client and a model name, and the system prompt is optional. History begins as an empty list and grows with every exchange.
2. The new user turn joins the history before the request goes out.
3. The call carries the model, the system prompt and the complete list, never the latest message alone. `max_tokens` is 16000 by default.
4. `response.content` holds typed blocks, not a string. The generator keeps blocks whose `type` is `"text"`, `next` takes the first of them, and the empty string is the fallback when no text block exists.
5. The reply is recorded under the `assistant` role so the following request includes it, and the same string goes back to the caller.